**Q: My understanding is that once you have In-Client OAuth in a Zoom App, you use it for everything, including the first install. Correct?**

No. The zoom-apps-sdk example in the partner-built Zoom plugin (Anthropic's knowledge-work-plugins repository) compares two authorization approaches for Zoom Apps and gives each a different job. Web redirect opens a browser and then redirects back, and it is the approach for the initial install from the Marketplace. In-Client OAuth shows a popup inside Zoom with no redirect, and it is the approach for subsequent authorizations, where the example describes it as the best UX. So the first install from the Marketplace goes through the web redirect, and later authorizations use the in-client popup.